Once a conversation runs with thinking off, its effort level may have to stay fixed for every later message. On a model with this rule, the Claude API will not let an agent that began at `low` step up to `high` at a later turn, and the request comes back as a 400 `invalid_request_error`. The error text offers a choice between keeping the level already in effect and enabling thinking, which means omitting `thinking` or sending `{"type": "adaptive"}`. The feature blocked in this situation is per-message effort.